# Calculating the time budget for a large upload from Claude

Several clocks run when Claude uploads a file to a connector's MCP tool through the experimental `io.modelcontextprotocol/files` extension. Take a 300 MiB PDF as the case.

The storage's allowance to receive the file and respond is the longer of two figures: 80 seconds, or 30 seconds plus 1 second for each 4 MiB. The file holds 75 units of 4 MiB, so the second figure is 105 seconds and it applies. The two figures are equal at 200 MiB.

After the last byte, storage has up to 60 seconds to respond, but those seconds come out of the 105. If the last byte lands at second 90, only 15 remain. A pause in reading longer than 30 seconds fails the upload, as does missing either of the other limits.

The MCP server has its own clock, 60 seconds for each of the upload's two calls. A late answer can lead Claude to tell the user that it doesn't know whether the tool ran. In a Claude chat, both calls and all files share about 200 seconds, and overrunning that fails the upload or brings the same message.

To rehearse the transfer, send the file to the upload target (the address in the server's upload request) from a machine outside your network. Because the file exceeds 200 MiB, `--max-time` rises from 80 to 105:

```bash
curl --http1.1 --ipv4 --request PUT --data-binary @FILE \
  --header 'Content-Type: application/pdf' --header 'Expect:' --max-time 105 \
  --output /dev/null --write-out '%{http_code}\n' 'URL'
```

Match the method and headers to your target. When it lists no `Content-Type`, `--header 'Content-Type:'` keeps curl from supplying its own. The command prints the storage's status.